**Getting a 400 on a perfectly normal `user.message`. The last thing my Claude Managed Agents session reported was `stop_reason: requires_action`. Malformed payload?**

The session's state explains the error. `requires_action` means that the session is waiting on your client, and in that state it accepts only settle events. A `user.message` sent then returns a 400, unless the session has async tools.

Look for the tool call that is pending resolution. A call whose `evaluated_permission` is `ask` needs a `user.tool_confirmation`, and a custom tool's call needs a `user.custom_tool_result`. This state is an exception to the normal behavior, in which events sent to a `running` or `idle` session queue up and are processed in order.